**Sessions interrupted by a folder change in Claude Desktop**

Running sessions in Claude Desktop 20.12914.0 or later can be interrupted when the organization's bootstrap server, which supplies each user's settings, narrows folder access. The narrowing begins at once, yet a restart prompt appears too, since work already under way may hold on to its folder access until the app restarts. The edits that behave this way are making a folder read-only, taking a folder off the list, and introducing the list where none was set before, all in the key `allowedWorkspaceFolders`.